Nine sticky notes on a whiteboard list the procedures that a solar panel installer wants its internal Claude agent to handle, and the architect needs a sensible way to split them among departments. Each procedure will become an Agent Skill, a directory with a `SKILL.md` file and any bundled files.

Claude Platform's enterprise guidance groups Agent Skills into role-based bundles, and its three example bundles give the architect a pattern to sort by:

| Role | Skills in the bundle |
| --- | --- |
| Sales team | CRM operations, pipeline reporting, proposal generation |
| Engineering | Code review, deployment workflows, incident response |
| Finance | Report generation, data validation, audit preparation |

A note about drafting customer proposals therefore goes to sales, one about responding to an outage goes to engineering, and one about validating data goes to finance. Each bundle should hold only Skills relevant to that role's daily workflows.